**Letting groups decide a new member's access in Claude Enterprise**

To have a newcomer's access come from the groups they belong to once they have joined, an admin on a Claude Enterprise plan makes the choice in the invitation itself. The person sending it must be an Owner, a Primary Owner, or hold a custom role whose User Management permission is "Can manage." The role to pick for the invitee is "Custom," which has no built-in permissions and relies on the custom roles assigned to the member's groups.